`inferenceCredentialKind` is the key that states explicitly which credential Claude Desktop on 3P with Amazon Bedrock should use. When it is left unset and the configuration holds only part of the four `inferenceBedrockSso*` keys, in-app AWS sign-in is not enabled. The app turns to whichever other credential the configuration provides, such as a named profile or a bearer token. If there is none, it reports that no credential is configured.